*We're on `auto`, so I deleted the confirmation handling from our Go client for Claude Managed Agents. Auto means it never needs me, doesn't it?*

Put that code back. A tool call in a Managed Agents session pauses for the client's decision in two situations. One is `always_ask`. The other is `auto` when no determination was reached, so `auto` can still hand a call to you.

The good news is that one check covers both. In the Anthropic Go SDK, either kind of pause appears on the session stream as an event whose `EvaluatedPermission` is the ask constant:

```go
current := stream.Current()
if current.EvaluatedPermission == anthropic.BetaManagedAgentsAgentEvaluatedPermissionAsk {
    // paused: decide, then send a tool confirmation
}
```

Answer with a tool confirmation through `client.Beta.Sessions.Events.Send`, allowing or denying the call.